**Get Session: input and return type**

The Claude API's beta Get Session endpoint, `GET /v1/sessions/{session_id}`, has exactly one path parameter. That parameter is `session_id`, a string that identifies which session to fetch. The response is a `BetaManagedAgentsSession` object, the type that represents a Managed Agents `session`. In the example 200 response, the returned object carries `"type": "session"` and an `id` such as `sesn_011CZkZAtmR3yMPDzynEDxu7`.